# Self-check quiz: `fallbacks` on a message thread

Background: a message thread is a beta feature of the Claude Messages API (header `message-threads-2026-08-12`). A create request stores the conversation, and continue requests send only new messages. Server-side `fallbacks` let another model write the response. These questions concern the Claude API.

**1. Your create request had no `fallbacks`. Can the third request add it?**
No. The field must be on every request of the thread or on none. Adding it midway, or dropping it, returns a 400 `thread_fingerprint_mismatch`.

**2. Every request sends `fallbacks`. Can its value differ between requests?**
Yes. Only the field's presence has to stay constant.

**3. How do you tell that a fallback model answered, and why does it matter?**
Look for a `fallback_message` entry in `usage.iterations`. A thread keeps one model, so the API does not store that response, and you cannot continue from it.

**4. What do you send next?**
Send a new create request with the full conversation, including the fallback response and your next message, and keep the server-side fallback beta header. The SDK's thread helper takes this path.

**5. What if you want the fallback model to handle the rest?**
Start a new thread with `model` set to the model named in the `fallback_message` entry, and leave `fallbacks` out.

**6. A Claude Sonnet 5.6 thread returned a refusal, with no error and no fallback attempt. Is that possible?**
Yes. On Claude Opus 5.6 and Claude Sonnet 5.6 threads, the API might skip the fallback models silently and return the refusal. Send the full conversation without `thread` to have them tried. If a tool runner is using a thread, turn the thread off.